Spreading text segments across one line of a .docx file starts with a `\t` between them, as in `"Left\tCenter\tRight"`. Each stop is then described by a type (`LEFT`, `CENTER`, `RIGHT` or `DECIMAL` from `TabStopType`) and a position, such as half of `TabStopPosition.MAX` for a centered stop. The DOCX Library Tutorial in Anthropic's resume-generator demo (claude-agent-sdk-demos) collects these objects, for the `docx` library, in the Paragraph's `tabStops` array:

```javascript
new Paragraph({
  tabStops: [
    { type: TabStopType.LEFT, position: TabStopPosition.MAX / 4 },
    { type: TabStopType.CENTER, position: TabStopPosition.MAX / 2 },
    { type: TabStopType.RIGHT, position: TabStopPosition.MAX * 3 / 4 }
  ],
  children: [new TextRun("Left\tCenter\tRight")]
})
```